**Does `thinking: {"type": "disabled"}` work on every Claude model? I want one switch that cuts cost on routine calls.**

It doesn't. Just a few Claude models let you turn thinking off, and in the Messages API `thinking: {"type": "disabled"}` works only on the models that accept that value. In Claude Managed Agents it isn't an option at all, because thinking is always on there.

Start by lowering effort. Effort sets how readily and how deeply Claude thinks, and reducing it is the recommended response when routine requests cost too much or take too long. Consider turning thinking off only after that, and only on a model that supports it.